**Where does TypeScript's `AnthropicGoogleCloud` come from?**

*A coworker's snippet has `new AnthropicGoogleCloud()` with the import line cut off. Which npm package exports it?*

It is exported by `@anthropic-ai/google-cloud-sdk`, the TypeScript package for Claude Models on Google Cloud (Anthropic managed), the Anthropic-operated Claude API that you reach through a Google Cloud project. Install it first:

```bash
npm install @anthropic-ai/google-cloud-sdk
```

The missing line is a named import, with braces:

```typescript
import { AnthropicGoogleCloud } from "@anthropic-ai/google-cloud-sdk";

const client = new AnthropicGoogleCloud();
```

From there, `client.messages.create(...)` works the way it does on the regular Anthropic client, within the platform's per-feature limits. This client is in beta, and the latest release is the one to install.